Before Claude Desktop on 3P can sign users in at an organization's OpenID Connect identity provider, the desktop app needs a registration there as a public OAuth client using PKCE. The client ID of that registration goes into the `inferenceIdpOidc` object (version 2.7032.0 and later). Just one of the object's 12 attributes carries the required mark, and this is it: `clientId`. The example pairs it with an issuer so the provider's endpoints can be discovered.

```json
{
  "inferenceIdpOidc": {
    "clientId": "<client-id>",
    "issuer": "https://<issuer-host>"
  }
}
```